**Q: Multi-cloud shop. Is fallback credit generally available anywhere yet, and does the token behave the same on each cloud?**

It is beta everywhere it's offered. Fallback credit (beta header `fallback-credit-2026-07-01`) lets you retry a refused Claude request on another model without paying to cache the conversation twice. The platforms are:

- Claude API
- Claude Platform on AWS
- Microsoft Foundry
- Amazon Bedrock
- Amazon Bedrock (bedrock-runtime)
- Claude Models on Google Cloud (Anthropic managed)
- Claude Models on Google Cloud (Google managed)

One difference concerns what the credit token is tied to. Amazon Bedrock, including bedrock-runtime, and Claude Models on Google Cloud (Google managed) have no workspaces, so there the token is bound to your caller identity.